**Connection looks healthy, case never finishes**

*Bytes keep arriving on one streaming call in my Claude eval, yet no answer ever completes. My "no data for a while" timer stays quiet. What am I missing?*

Those bytes are probably keepalives. A hung streaming connection can emit them indefinitely, and each one looks like activity to an inactivity-based timer, so that timer may never fire.

Add a hard wall-clock ceiling on the total time of each case, measured without regard to whether the stream seems alive. Only that kind of limit reliably gets the slot back. When it fires, fail the case and record a timeout, not a zero. Be aware that the ceiling can't abort the underlying request, which may keep running in the background.